**Q: Did Anthropic ever ship a way to see what my agents are doing step by step? I vaguely remember an announcement.**

Yes. On October 14, 2026, Anthropic announced agent observability on the Claude Platform. The feature takes the form of OpenTelemetry (OTel) traces, which come from three places: Claude Managed Agents, the Messages API, and Anthropic SDKs. Those traces can be sent to any OTel tool, where you can follow each step an agent takes. At the time of that October 14, 2026 announcement, OpenTelemetry traces on the Claude Platform were in public beta.